**Measuring a developer's Claude Code output**

Commits, pull requests, sessions, artifacts and lines of code are all reported per member for Claude Enterprise organizations that use Claude Code. Pull requests created via Claude Code appear as `pull_request_count`, and commits made through it as `commit_count`. Lines added and removed are `added_count` and `removed_count` inside `lines_of_code`. Sessions and artifacts are `distinct_session_count` and `artifacts_created_count`. All five fields live in `claude_code_metrics.core_metrics`, which the Claude API's beta List User Activity endpoint (`GET /v1/organizations/analytics/users`, `read:analytics` scope) returns on each row.